**I grepped `tunnel-client` for my test tool call on a Claude Enterprise MCP tunnel and found nothing. Isn't that where requests get logged?**

Completed requests appear in the proxy's log, `mcp-proxy`, as `request completed` lines. Run the search within 2 minutes of the call, since both commands look back only that far. On Helm (use your install's name if it differs from `mcp-tunnel`):

```bash
kubectl -n mcp-tunnel logs -l app.kubernetes.io/component=gateway \
  -c mcp-proxy --prefix --tail=-1 --since=2m | grep "request completed"
```

On Docker Compose, from the deployment directory:

```bash
docker compose logs --since 2m mcp-proxy | grep "request completed"
```

Then pick out the line that has the connector's hostname in `request_host` and read its `status`. For research preview tunnels, these commands apply only on release 3.0.0 or later.